**Some citations in my `ip-legal` drafts name a source and others say `[verify-pinpoint]`. What's the difference?**

The tag tells you where the citation came from. The `ip-legal` plugin in Anthropic's claude-for-legal repository sorts citations into tiers so that your verification time goes where it matters. When a citation was retrieved through CourtListener or Descrybe, two legal research connectors, it is tagged with that source and can be traced back to it. When it came from the model's knowledge or from a web search, it is tagged `[verify]` or `[verify-pinpoint]` instead. Citations in that second group should be checked against a primary source before anyone relies on them.